**Q: Does MVB Bank send raw customer data to Claude?**

No, according to Joel Hawks, MVB Bank's SVP of AI, Automation, and Data. In Anthropic's case study on the bank he says: "We take protecting our customers' data very seriously, which is why information is anonymized before it ever reaches the model." Anonymization is MVB's safeguard for what goes into the AI model. It sits alongside separate checks on what comes out: a person is always in the loop when AI is involved, and results that fall below a tested confidence threshold are sent to a person for review.